Forgetting one assignment opens an MCP server scope to all agents of a self-hosted Claude Managed Agents deployment: in Keycloak, a client scope with no role reaches every agent. The administrator avoids this by creating a realm role for the scope and assigning it on the client scope's **Scope** tab. That role can't contain other roles, can't be among the default roles, and can't belong to any group. The client scope itself takes the MCP server scope's name and is attached to the deployment's client as optional.